Michael Truell, co-founder of the AI coding platform Cursor, divides the history of AI coding into four eras: "the tab era, the assistive editor era, the coding agents era, and now remote agents." He laid out this sequence in a Q&A with Anthropic when asked about the newest generation of coding agents. One of the important blockers to tackle, Truell said, is giving coding agents their own computer.